A developer's research assistant gives good answers, but it spends many tokens reasoning and calling tools on simple questions. He has already set up caching and tightened his prompts, and he is unsure whether to switch models next.

The Claude API offers two different levers here. The `effort` parameter scales how many thinking and tool-use tokens the model spends on a problem without changing which model is running. Lowering it cuts output tokens and turns while keeping capability intact. Swapping the model string changes both the per-token price and the intelligence ceiling.

For that reason he tries `effort` first on his baseline model, the one the product already uses, and reruns his quality tests at each level. Support varies by model: per the Claude Cookbook's August 9, 2026 guide, Opus and Sonnet accept `low` through `max`, while Haiku 4.5 takes no `effort` parameter.